**A button that contacts the server without a prompt**

Kenji reviews a colleague's inventory dashboard, an MCP App that renders in Claude. Asking Claude to adjust a row produces an approval prompt. Clicking the dashboard's refresh button runs a tool on the MCP server with no prompt at all, and Kenji files that as a bug.

Both behaviors are expected. Adjusting the row uses an app tool, which the view (the rendered UI) registers for Claude to call, and Claude asks the user to approve it unless a saved choice such as **Always allow** applies. The refresh button works in the other direction: the view calls its own server's tool with `app.callServerTool` from the MCP Apps SDK for TypeScript. For those calls, the user doesn't see the approval prompt.

Kenji closes the bug. App tools aren't available in every organization or conversation.